A notification that Claude has finished a task or needs action, and the background sound that calls for attention, come from two different permissions in the Claude in Chrome extension: `notifications` for the alert and `offscreen` for the sound. Running a scheduled task at a chosen time, like a daily check on a website, depends on `alarms`. Fetching files from websites and opening them at the user's request depends on `downloads`. All four must be granted to install and use the extension.